**Q: Is it true that the main reading pass in the Claude for Healthcare contracts skill runs with no tools whatsoever?**

Yes. In the primary sweep, each document is read by a one-shot extraction session that is spawned with every tool disabled:

```
--disallowed-tools "*"
```

Such a session can emit findings and nothing else, and a quote that isn't verbatim in the document is refused at insert. Reader agents, which do hold tools, run in only two situations: the rescue pass, which covers documents that the direct sweep couldn't finish, and surfaces that have no `claude` CLI.